"Needs consent to share" is one of two tiers of sensitive information that automated message checks look for in Claude Duet, Anthropic's agent that sends messages on a user's behalf. It covers private information outside the "Never share" tier, such as health or finances. Claude Duet shares this only if the user has explicitly approved it. Because the user's own request counts as consent, "send a note to my dentist about my tooth pain" generally won't need additional approval.